**Can I save money in Claude Code by flipping fast mode on for the tricky bits and off again for the rest?**

Frequent flipping has a cost of its own. When you first enable fast mode in a conversation, Claude Code bills the conversation up to that point as a cache write at fast mode pricing. Early on there is little history, so the charge is smallest at the start of the conversation.

Switching later isn't free either. Fast mode and standard speed each keep their own cache, so every further switch between them bills part or all of the conversation again. For the best cost efficiency, run `/fast` when the session begins instead of toggling mid-conversation.